**Q: We call Claude Sonnet 4.5 through the API with a custom temperature. Does that affect the watermark in the text, or is it always there?**

It can affect it. The text watermark is the imperceptible mark that supported Claude models embed in generated text. Output from Claude Sonnet 4.5 may not reliably carry it when `temperature`, `top_p`, or `top_k` is set to a non-default value. The same caveat covers five other models: Claude Opus 4.6, Opus 4.5, Opus 3, Sonnet 4.6, and Haiku 4.5. Changing any one of the three parameters is enough for the caveat to apply. If text from your custom-temperature calls shows no detectable watermark, that result doesn't mean the text wasn't generated by Claude.